**Marking an MCP result as stale from the moment it arrives**

A Model Context Protocol (MCP) server whose result should never count as fresh sends a time-to-live of zero. The client SHOULD then regard the response as stale at once and is free to fetch it again whenever the result is needed. Going below zero is not permitted, and a client that receives a negative number SHOULD disregard it and act as though it were zero. The field in question is `ttlMs`, measured in milliseconds and required to be >= 0 by SEP-2549 (created 2026-04-09, status Final, kept as a historical design record).